Returning from a week's leave, a partner cannot remember which client she left Claude working on, and she wants one reliable place to check. In the employment-legal plugin of Anthropic's claude-for-legal repository, the matter-workspace skill records this in a single line. The `Active matter:` line under `## Matter workspaces` in the practice-level CLAUDE.md (`~/.claude/plugins/config/claude-for-legal/employment-legal/CLAUDE.md`) is the single source of truth for which matter is active, and no separate state file exists. Two subcommands work by editing it. Running `/employment-legal:matter-workspace switch <slug>` changes the line to name that matter, where the slug is the matter's short identifier. Running `/employment-legal:matter-workspace none` detaches from every matter and sets `Active matter:` to this value:

```
none — practice-level context only
```

Reading that one line tells her whether a matter is active and which one.